`unauthorized_client` and a timeout are two ways that the Linked billing (beta) code exchange with `auth.claude.com` can fail, and they need different handling. The error usually traces back to app setup: no operator service account, no default workspace, or a workspace that is archived. A timeout calls for a retry, in which you send the same code once more.